# Timeline of a long-running Snowflake SQL API statement

This sequence traces one slow query through the Snowflake SQL API v2, as documented by the snowflake-api skill in Anthropic's claude-tag-plugins repository.

**Submission.** The client sends `POST /api/v2/statements`, and the call blocks for a fixed window of about 45 seconds.

**About 45 seconds in.** If the statement has not finished, the POST falls back to `202`. The body carries `code: "333334"`, a `statementStatusUrl`, a `statementHandle` (the identifier used in later URLs) and a message like "Asynchronous execution in progress."

**Polling.** `GET /api/v2/statements/{handle}` answers `202` while the statement still runs, `200` with data, `422` if the statement failed, and `404` if the handle is unknown or expired.

**An attempted stop.** The client may call `POST /api/v2/statements/{handle}/cancel`. Cancellation is best-effort, so the `200` that comes back does not show that it took effect.

**The execution limit.** A statement that runs past the request's `timeout` value, in seconds, is cancelled with `408`. This limit has no connection to the blocking window of the POST. It defaults to the account's `STATEMENT_TIMEOUT_IN_SECONDS`, and `0` selects the maximum of 604800 seconds.

**Completion.** Results are divided into partitions, listed in `partitionInfo[]`. Partition 0 arrives inline with the `200`, and the others are requested with `?partition=N`.

**The 24-hour window.** Partitions are immutable and can be fetched independently of one another for 24 hours.